In Jupyter, Sofia, a graduate student in economics, asked Claude for an elaborate multi-chart workbook on her first try. The cell sat at `[*]` for a minute, so she assumed it had hung and stopped it.

A wait like that is normal for Claude Skills, the beta feature that lets Claude build files from packaged instructions and code via `client.beta.messages.create()` in the Anthropic Python SDK. The Claude Cookbook Skills tutorial of October 14, 2025, which defaults to `claude-sonnet-4-6`, notes that generation needs code execution and file creation and typically lasts 40 seconds to 2 minutes. It warns against interrupting the cell, which shows `[*]` while running and may display "Executing..." for 1-2 minutes.

Sofia should let the cell finish, begin with a minimal example to verify her setup, and add charts and formatting step by step. Very complex documents can take longer still.